A developer who connects to a Claude Managed Agents stream while the model is already mid-request will see no incremental text for that in-flight event, even after asking for previews through `event_deltas[]`. One connection's opt-in also does nothing for another connection, and delivery ends when the opted-in connection closes. Session-level streams and individual thread streams behave identically here. These are the delivery limits of live previews, whose `event_delta` events are sent to one open, opted-in connection and are not replayed on reconnect.